At a vineyard, the irrigation agent may open a valve only after the foreman agrees, and the developer wants to know what stands between the request and flowing water. The valve function is a custom tool in a Claude Managed Agents session with async tools, and its calls arrive with `evaluated_permission` set to `ask`. The Python reference client makes three checks. The `user.tool_confirmation` that the server echoes must have `result == "allow"`. The call's ID must be absent from `closed`, the calls that already have a result. And the ID must be in `approved`, the calls that this client itself allowed.

```python
call = asked.pop(event.tool_use_id, None)  # asked: calls awaiting the echo
if call and event.result == "allow" and call.id not in closed:
    threading.Thread(target=run, args=(call,)).start()

# inside run(call)
if call.evaluated_permission == "ask" and call.id not in approved:
    raise PermissionError("this client didn't approve the call")
```

When the third check fails, that message goes back as an error result and the valve stays shut.